OAuth clients differ in whether they have a secret and how they send it, and a Claude Managed Agents (beta) vault credential for an MCP server records which case applies. A confidential client that puts its secret in the request body takes `{type: "client_secret_post", client_secret: "..."}`. One that uses HTTP Basic auth takes `{type: "client_secret_basic", client_secret: "..."}`. A public client, having no secret, takes `{type: "none"}`. The chosen object goes in `refresh.token_endpoint_auth`, a discriminated union within the `mcp_oauth` credential.